`/pre-meeting`, a skill in Anthropic's Claude for Financial Advisors plugin, tells Claude to offer only what the current run can actually deliver. The rule applies to the further analytics reads, such as a wealth projection or a peer or model comparison, that Claude can propose after writing a prep document. If no analytics platform is connected, or no portfolio was saved, those reads are left off the menu entirely.